**`platform_service_account_workspace_member_added`**

This activity type in the Claude Compliance API feed (`GET /v1/compliance/activities`) means that a service account was added as a member of a workspace. Alongside `service_account_id` (the tagged ID of the service account) and `workspace_id`, the record can carry `workspace_role`, a string naming the role the service account was given in that workspace. One example value is `workspace_developer`. The `workspace_role` field is optional and nullable, so it may be absent from a record or set to null.